**Renaming one function regenerates the entire module**

An agent asked to rename a function in a long source file outputs the file from top to bottom. Claude Fable 5.1 does this more readily than Claude Fable 5. The end result normally matches a targeted edit, so the loss is in time and output tokens; short files and files that are mostly changing are the exceptions. Adding a surgical-edit instruction ("when it will not affect the end result, try to surgically edit a file rather than rewrite the entire thing") to the first user message or system prompt restores Claude Fable 5's behavior on small and medium changes.